On Friday, Marcus left a refactor unfinished, exited Claude Code, and chose to keep the isolated copy of his repository. On Monday he wants both the files and the conversation back.

The kept copy is a git worktree, a separate working directory on its own branch. To return to it, he goes to the main checkout and combines two flags:

```bash
claude --worktree <name> --resume <session-id>
```

The session ID is the one Claude Code printed when he exited. For `<name>`, he types the folder name found under `.claude/worktrees/`, writing `/` in place of any `+`. His folder is called `refactor+billing`, so the name he passes is `refactor/billing`:

```bash
claude --worktree refactor/billing --resume <session-id>
```